The author of a command-line tool that drafts commit messages streams Claude's answer in Rust, yet the terminal shows the text in late bursts instead of word by word. The display pattern for the Claude API Rust SDK has three parts: import `std::io::Write`, print each text delta (an incremental piece of response text) with `print!("{text}")`, and flush standard output right after each print.

```rust
use std::io::Write;

let mut stream = client.messages().create_stream(params).accumulate().await?;
while let Some(event) = stream.try_next().await? {
    if let Some(text) = event.text_delta() {
        print!("{text}");
        std::io::stdout().flush()?;
    }
}
```

The `std::io::stdout().flush()?` line pushes each fragment out to the terminal as it is printed, and the `Write` import brings `flush` into scope. With both in place, the commit message appears as it arrives.